**Reading every page of environments**

Collecting the full set of environments from the Claude API's beta List Environments endpoint (`GET /v1/environments`) can take several requests. After each response, look at `next_page`. A `null` there ends the loop, since nothing remains to fetch. A string there is an opaque cursor for the following batch:

```json
"next_page": "page_MjAyNS0wNS0xNFQwMDowMDowMFo="
```

Copy that string unchanged into the next request's query string, under the parameter named `page`.

```
GET /v1/environments?page=page_MjAyNS0wNS0xNFQwMDowMDowMFo=
```